**`-h` / `--help` in `mcp-inspector`**

`-h` / `--help` behaves in two ways in `mcp-inspector`, the launcher binary of the MCP Inspector for Model Context Protocol (MCP) servers. When no mode flag (`--web`, `--cli` or `--tui`) is given, the help flag prints the launcher's help and exits wherever it appears on the command line, even after a server command. When a mode flag is given, the help flag is forwarded to that client.

```bash
mcp-inspector --cli --help   # prints the CLI's full flag reference
```